`diagnostics` is the field for cache diagnostics on the Message and MessageCreateParams types. Version 1.36.0 of the Anthropic CLI (`ant`), released on 2026-09-28, recorded cache diagnostics as generally available with the field on both types. The feature had been supported as a beta since version 1.8.0 (2026-05-13). Version 1.36.0 also added the `between_tools` thinking type.